# How to write a Workload Identity Federation profile by hand

Workload Identity Federation (WIF) trades an identity provider's JWT for a short-lived Anthropic access token. The Anthropic SDK can read the exchange parameters from a profile, which is a named JSON config file.

**Step 1: find the configuration directory.** The SDK uses `$ANTHROPIC_CONFIG_DIR` first. Otherwise the directory is `~/.config/anthropic` for Linux and macOS or `%APPDATA%\Anthropic` for Windows.

**Step 2: create `configs/production.json` in that directory.** The file name without its extension is the profile name.

```json
{
  "version": "1.0",
  "authentication": {
    "type": "oidc_federation",
    "federation_rule_id": "fdrl_...",
    "service_account_id": "svac_...",
    "identity_token": {
      "source": "file",
      "path": "/var/run/secrets/anthropic.com/token"
    }
  },
  "organization_id": "00000000-0000-0000-0000-000000000000",
  "workspace_id": "wrkspc_...",
  "base_url": "https://api.anthropic.com"
}
```

Replace the placeholder IDs with your own. The rule ID, service account ID and token location belong inside `authentication`, while `organization_id`, `workspace_id` and `base_url` sit at the top level.

**Step 3: decide on the optional parts.** The `version` value is a string in `major.minor` format. You can leave it out of a hand-written config, and the SDK then treats the file as the current version. You can also drop `authentication.identity_token`, in which case the SDK takes the JWT from `ANTHROPIC_IDENTITY_TOKEN_FILE` or `ANTHROPIC_IDENTITY_TOKEN` in the environment.

**Step 4: activate it.**

```bash
ant profile activate production
```

This `ant` CLI command writes the one-line `active_config` file in the configuration directory. The SDK uses that name unless `ANTHROPIC_PROFILE` is set, and it falls back to `default` when neither supplies a name.